**What actually happens under the hood when I hand a Pydantic class to `client.messages.parse()` in the Anthropic Python SDK?**

Four steps run for you when the class is passed as `output_format`:

1. The SDK transforms the Pydantic model's schema.
2. It sends that schema to the Claude API as `output_config.format`, the request field for JSON outputs.
3. It validates the response from Claude.
4. It returns the parsed model in `parsed_output`.

Say the class is `ContactInfo`, with `name`, `email` and `plan_interest` as strings and `demo_requested` as a boolean, and you ask `claude-opus-5-6` to extract details from a sales email. Then `print(response.parsed_output)` shows a model instance rather than a JSON string:

```text
name='John Smith' email='john@example.com' plan_interest='Enterprise' demo_requested=True
```